During a quiet week, the lone developer at an orchard cooperative asks what to prepare in case a buyer's tablet vanishes while signed in to Claude. The cooperative's only key can read members but change nothing.

Create an Enterprise Admin API key with both `write:members` and `read:members` ahead of time. In Claude Enterprise, the read scope covers the email lookup, and the key is then ready for `POST /v1/organizations/users/{user_id}/sign_out`, the beta endpoint that signs a member out everywhere.

If the tablet goes missing before that key exists, an owner can use **Sign out everywhere** on the Members page of claude.ai organization settings in place of the lookup and the request. An owner can't apply that action to their own account and instead ends their own sessions from their account settings in claude.ai. On either route, sign the person out of the identity provider first, or disable their account there.